**Q: How do we buy Chainguard? Can our Anthropic commitment pay for it?**

Chainguard, the software supply chain security product labeled "Powered by Claude," is available through Claude Marketplace. If your organization is eligible, it can put a portion of its Anthropic commitment toward the purchase. Two limits are built into that statement: the option depends on eligibility, and what can be applied is a portion of the commitment. The Claude Marketplace listing for Chainguard says "Contact our team to find the right path for your organization."